**Q: We just applied the unified HIPAA configuration on Claude Enterprise. I assume that shut off all the Claude Code cloud features automatically?**

Don't assume so. Applying it can turn off cloud sessions, cloud scheduled tasks, and Remote Control, but any of them that were already on and available to your members can stay on. Check all three toggles afterward and turn off whichever your policies don't allow. They live in two places:

- **Cloud sessions** and **Remote Control** are at **Organization settings > Claude Code**.
- **Scheduled tasks** is at **Organization settings > Capabilities > Automation**.

Look at the second location even if cloud sessions are off, because developers' cloud scheduled tasks run whenever the **Scheduled tasks** toggle is on.